Someone who wants to add a review rule about hand-written code in the Anthropic SDK for Ruby has one place to put it: under the heading "This repository's own rules". Edits to any other part of the review instructions should be made in the generator, because the generator produces all of the remaining text. This split is stated in REVIEW.md in the GitHub repository anthropics/anthropic-sdk-ruby.